**Page size for listing federation issuers**

*Only getting 20 issuers back from `GET /v1/organizations/federation_issuers`. Max per page?*

100. Twenty is the default page size of the Claude API's List Federation Issuers endpoint (beta), and the optional `limit` query parameter changes it. `limit` is the number of results per page and takes a number from 1 to 100.

```bash
curl "https://api.anthropic.com/v1/organizations/federation_issuers?limit=100" \
    -H 'anthropic-version: 2026-10-21' \
    -H "Authorization: Bearer $ANTHROPIC_API_KEY"
```

Use an OAuth access token with the `org:admin` scope as the bearer value; Admin API keys are not accepted. If your organization has more issuers than fit on one page, the response's `next_page` cursor lets you fetch the rest by passing it as the `page` query parameter.